`claude_artifact_organization_pin_updated` is an activity type in Anthropic's Compliance API feed, which is listed with `GET /v1/compliance/activities`. Its object is named `ClaudeArtifactOrganizationPinUpdated`. The activity records that a Claude artifact was pinned, which makes members see it first among the organization's shared artifacts, or that such a pin was removed. Its `action` field holds one of three values: `"pinned"`, `"unpinned"` or `"unspecified"`. Pinning does not change who can open the artifact.